**Who should decide which old thinking blocks stay in a Claude conversation, my code or the API? I worry about paying for blocks that go unused.**

Leave it to the Claude API. On a later user turn, sending the blocks back is recommended: the API keeps or strips them depending on the model, and it bills only the ones that it keeps.

The same goes after a model switch. Send the blocks that the other model wrote, and the API drops any that the current model can't read, with no charge. Stripping another model's blocks yourself has a real cost, because it also loses a fallback credit. Add each response's `content` to `messages` as one assistant message, unchanged.